**Checking the browser, the sign-in and the network**

Claude Code's Chrome integration depends on a running Chrome whose Claude in Chrome extension uses the same claude.ai account and organization as Claude Code, and on network access from Claude Code to `bridge.claudeusercontent.com`. Troubleshooting goes in that order: verify the open browser and matching sign-in, then look at whether the network permits the connection to that host. When either condition is unmet, Claude Code can report "No browsers are connected".